**Questions and answers on Freedom Forever's use of Claude Agent SDK and Claude Code**

*Does everyone who works with Freedom Forever's agents write SDK code?*
No. The solar installer built an internal "agent console" over Claude Agent SDK as a platform for the whole team. A handful of developers work in the SDK layer itself, while many more set up skills and workflows in the console's UI.

*What happened when structured outputs arrived?*
VP of Product Rob Richardson said the team removed its custom workarounds and simply switched the feature on.

*Where does Claude Code fit?*
Claude Code is Anthropic's command-line tool for agentic coding. Freedom Forever built much of its internal tooling, benchmarks and reporting infrastructure with it.

*What does the file validation agent check?*
It processes about 1,500 documents, validating utility bills against internal system requirements. The bills often show meter numbers and past usage in charts, a format that traditional OCR struggles with, and many arrive as photos of someone holding the page.

*Did that agent uncover anything unexpected?*
Richardson said the team found gaps in its validation rules: "By enabling web search, the agent was able to fill in missing information for deeper validation—and then commit those learnings to a knowledge base so future runs are even more capable."

*How does the company judge the overall effect?*
By installation timelines, which Richardson called its most important metric. He said timelines had never been faster nor quality better, and that Claude and the agent system were affecting that.

*What holds back further automation?*
Richardson pointed to Freedom Forever's need to open more workflows and build more tools, and said the agent's ability to orchestrate and make decisions was not the limit.